`GET /v1/compliance/organizations/{org_uuid}/user_preferences`, in beta on the Claude Compliance API, can be called with curl as shown below to list members' personal preferences. `$ORG_UUID` holds the Enterprise organization's UUID, and `$ANTHROPIC_COMPLIANCE_API_KEY` is sent as a bearer token in the `Authorization` header. The endpoint's documented headers are `anthropic-version` and an optional `x-api-key`.

```bash
curl https://api.anthropic.com/v1/compliance/organizations/$ORG_UUID/user_preferences \
    -H 'anthropic-version: 2026-10-21' \
    -H "Authorization: Bearer $ANTHROPIC_COMPLIANCE_API_KEY"
```